**Q: Is there a script that replays the sample conversations for the commerce-agents retail demo, so I don't have to type them in?**

There is: `scripts/smoke_chat.py` in anthropics/commerce-agents.

```bash
scripts/smoke_chat.py --vertical retail
scripts/smoke_chat.py --vertical retail --merchant
```

The first form runs the retail README's three sample storefront turns, which cover finding a tent, comparing two options and adding one to the cart. The `--merchant` form runs the README's five sample portal turns. In that portal run, the third turn, "Looks right — approve the restock.", is a chat approval, and it applies nothing until the change is approved on its card. The last two turns come after that card approval.